**A tool switched off for Claude can still be used by its server's page**

Switching off a local MCP server's tool for Claude doesn't put it out of reach of that server's own page in Code, although an organization's block does hold. Each press of Allow once in Code also lets such a page send Claude a message. Loading is possible from websites named nowhere but in the server's resource list. Third-party (3P) deployments received these changes on 2026-12-15 in Claude Desktop v19.28495.1, and they apply to interactive pages from MCP servers.